**Organization Git marketplaces on computers without Git**

Plugins from an organization's Git marketplaces became installable on computers without Git in Claude Desktop v20.12914.0 (2026-12-31), for third-party (3P) deployments. The exception was a marketplace whose `credentialKind` is `userGit`. On computers without Git, files kept in Git LFS arrived only as placeholders. A later release made such files arrive only as placeholders on every computer.